Who can fix a cloud connection that self-service won't change? The developer of a construction-site daily-log summarizer has two such problems. One AWS account points at the wrong Anthropic organization, and a batch of new accounts can't be added because a limit has been reached.

Both involve links for user profiles, which identify end customers on requests to Claude. On Amazon Bedrock, each AWS account that sends user profile IDs is linked to the organization that creates those profiles; Google Cloud projects are linked likewise for Claude Models on Google Cloud (Google managed).

The Verification Portal refuses an account or project that's already linked to another organization, and it limits how many you can link. In both cases the contact is your Anthropic account team. Ask them to move the mislinked account to the right organization and to let you link more than the limit.